To save effort, Beatrix wants to put Claude's programs on a network share once and mount it on all of her Linux servers. Some of those servers also drop each SSH login into a container.

For Claude Desktop SSH remote sessions with preinstalled programs, the share won't do. The folder `/usr/libexec/claude-desktop-ssh`, which holds the remote server and Claude Code when the `sshHostProgramsPreinstalled` key is `true`, must be on the machine's own disk or in the container's image, not on a network share.

Beatrix therefore installs both files on the local disk of each ordinary server. Where SSH logins start in a container, she installs the files in that container's image. A symbolic link to the share isn't a way around the rule, because neither the folder nor anything inside it may be one. If a condition isn't met, users can see "Ask your admin to check Claude's installation".